**Q: Which parts of the DCF get the heavy outline?**

In the dcf-model skill from Anthropic's financial-services repository, which has Claude build discounted cash flow (DCF) models in Excel, thick 1.5pt borders go around the major sections of the model:

- Key Inputs
- Projection Assumptions
- 5-Year Cash Flow Projection
- Terminal Value
- Valuation Summary
- Each Sensitivity Analysis table

Each sensitivity table is framed individually. The 1.5pt line is the heaviest of the skill's three border weights; the 1pt and 0.5pt weights are assigned to sub-section dividers and data tables. The skill treats borders as mandatory for a client-ready model.